**I'm new to administering Claude for my company. Where do I change how long we keep our Cowork scheduled task runs, and am I even allowed to?**

That depends on your role. On Claude Enterprise plans, Owners and Primary Owners can set the relevant retention periods, and they do so in Organization settings > Data and Privacy. Two periods can be set there: the chat retention period and the retention period for all data. Both matter for Claude Cowork because, as Anthropic announced on December 8, 2026, most scheduled task runs follow the chat retention period, or the all-data period if that one is shorter. If you hold neither role, ask an Owner or Primary Owner in your organization to make the change.